**Q: My worry with AI review of deal documents is that I get a number and can't tell where it came from. Am I right that CREparser Deal Review is supposed to show its sources?**

Yes, that is what its Claude marketplace listing says. CREparser Deal Review, a plugin for reviewing commercial real estate documents such as rent rolls, T12 operating statements, offering memoranda, loans and leases, is described as working "with every figure cited to its source page or cells." So by the listing's account, each figure in the review points back to the page or the cells it was taken from, and you can check it against the original document during screening or due diligence.